Whenever a menu-costing plugin misbehaves, a restaurant group's developer digs out last week's zip file and uploads it again. The history fills with duplicates of old builds.

The Plugins API for Claude Enterprise can point members at a version that is already stored. `POST /v1/organizations/plugins/{plugin_id}` (scope `write:plugins`) changes the served version, the one that members receive, of an organization-owned plugin. In Python:

```python
client = anthropic.Anthropic()

plugin = client.organization.plugins.update(
    "plugin_01Hq3vX8kZcN2mB7pR4tY9wL",
    served_version_id="pluginver_01Jd5sK2nQ8wE4rT6yU1iO3p",
)
```

An earlier version's ID rolls the plugin back. A newer ID promotes a build that was stored without being served. Chefs get the change before the response returns, and no version is created. When content scanning is on, the version must be one that members can be served.

The request also pins the plugin, so later uploads are no longer served automatically. Neither the API nor claude.ai can remove that pin.